With a demo due in two hours, a hackathon team building a pub-quiz host in Python notices that its long question bank and chat history are resent to Claude on every turn. Nobody has time to work out which piece of the request to tag for reuse.

The quickest route to prompt caching on the Claude API is a top-level `cache_control` on `messages.create()`. A breakpoint is the position up to which the prompt gets cached, and the top-level form places it automatically on the last cacheable block.

```python
client.messages.create(
    model=model,
    max_tokens=max_tokens,
    system=question_bank,
    messages=history,
    cache_control={"type": "ephemeral"},
)
```

This option fits cases that need no fine-grained placement. If the team later wants a breakpoint at one specific boundary, such as the end of a shared preamble followed by varying questions, `cache_control` goes on that individual content block.